Deon supports a team of mobile developers, and one of them reports that the information bar at the bottom of Claude Code never appears in one project. The script is executable and prints correctly when run by hand, so Deon wants evidence rather than guesses.

The bar is Claude Code's status line, which runs the shell command configured in `statusLine`. Deon asks the developer to launch with debug logging:

```bash
claude --debug
```

The log contains this line:

```text
Status line command skipped: workspace trust not accepted
```

Claude Code logs that message when the workspace trust dialog has not been accepted. Because `statusLine` runs a shell command, it falls under the trust rule used for hooks in settings files, and the bar remains blank in the meantime. The fix is to restart Claude Code and accept the trust dialog. Trust accepted for a parent directory also counts when it extends to the folder.